**I "cleaned up" a Claude Managed Agents snippet in Ruby by deleting the stray underscores after `system` and `send`. Those were typos, right?**

They were deliberate, so put them back. The Anthropic Ruby SDK names the parameter `system_:` and the method `send_(`. Ruby already defines `Kernel#system` and `Kernel#send`, and plain `system` and `send` in the SDK would shadow those built-ins. The trailing underscore avoids the clash.

Keep the underscored forms throughout your Ruby Managed Agents code, for example when creating an agent:

```ruby
agent = client.beta.agents.create(
  name: "Release Notes Writer",
  model: :"claude-opus-5-6",
  system_: "You write concise release notes."
)
```

An update to the system prompt through `client.beta.agents.update` takes `system_:` as well.